**Q: We're shipping a change Friday that moves reference material out of our Claude API system prompt so it loads on demand. Any deployment gotchas?**

One big one: scope it to new conversations if your harness can. Loading context on demand, called progressive disclosure, means editing `system` or `tools`, and every conversation already underway was built on the old versions. Each of those conversations pays at deploy time with a restarted prompt cache. On Claude models that run the preserved-thinking check, which compares the conversation as sent, the thinking blocks in its history become invalid too. Anthropic's Preserved thinking page lists those models.

If your harness cannot separate old conversations from new ones, state that cost up front as part of the change.